`claude plugin validate`, run against a Claude Code plugin directory, leaves two files at the plugin root unread. A `SKILL.md` at the root isn't checked. A `CLAUDE.md` at the root isn't read either, and Claude Code issues a warning about it. A passing result for the plugin therefore tells you nothing about the contents of these two files.

```bash
claude plugin validate ./my-plugin
```